**Will my agent still reach its MCP server next week?**

*We want a Claude Managed Agents agent to keep using an OAuth-protected MCP server for a long stretch, but the access token we stored in the vault is short-lived. What decides whether access lasts?*

The deciding factor is the `refresh` block on the `mcp_oauth` credential. When it is present, Anthropic renews the token before it expires by posting a `refresh_token` grant to the block's `token_endpoint`, so access continues past the original expiry.

When the block is absent, nothing gets renewed. The stored access token works until it expires, and then the agent loses access to that server. Leaving `refresh` out is the right choice only when you hold an access token with no refresh capability. For long-lived access, include the block with `refresh_token`, `client_id`, `token_endpoint` and `token_endpoint_auth`.